**`omitClaudeMd` on `AgentDefinition`**

`omitClaudeMd` is an optional field on `AgentDefinition`, the type used in the `agents` option of the TypeScript Claude Agent SDK. Added in version 0.3.271, it lets a subagent run without the user, project and local CLAUDE.md files. It has no effect on managed policy files, which still load. Version 0.3.271 also removed `persistent` from the `MonitorInput` tool type.